`StartRawLiveStream()` is the Zoom Windows Meeting SDK call for an app that has streaming permission instead of recording permission. It is made on an `IMeetingLiveStreamController`, obtained from the meeting service. The Zoom plugin's raw video capture guide notes that the subscription process afterward is the same as for raw recording.

```cpp
IMeetingLiveStreamController* streamCtrl = meetingService->GetMeetingLiveStreamController();

SDKError err = streamCtrl->StartRawLiveStream();
if (err != SDKERR_SUCCESS) {
    std::cerr << "[VIDEO] StartRawLiveStream failed: " << err << std::endl;
    return;
}
```